**My editor is based on VS Code but isn't VS Code or Cursor**

*The install links I've found for the Claude Code extension cover only those two. Where do the rest of us download it?*

Get it from Open VSX, an extension registry. The Claude Code extension is available there for other editors built on VS Code:

```
https://open-vsx.org/extension/Anthropic/claude-code
```

You can also try searching for "Claude Code" in your editor's Extensions view. One caution applies: although Anthropic submits extensions for publication to the Open VSX Registry, Open VSX is third-party software like other extension marketplaces. Anthropic doesn't endorse it, maintain it, or audit it.